`target.service_account.service_account_id` and `issuer_id` link an `anthropic_federation_rule` to its service account and issuer. Set them by reference so that Terraform destroys the rule before either one; the Claude API can't archive an issuer or service account while a rule that isn't archived still refers to it. Literal strings don't give Terraform that ordering.

```hcl
issuer_id = anthropic_federation_issuer.github.id
target = {
  service_account = { service_account_id = anthropic_service_account.ci.id }
}
```